**Managed `extraKnownMarketplaces` and `autoUpdate`**

`extraKnownMarketplaces`, when set in managed settings, lists plugin marketplaces for Claude Code. The notes for version 2.1.331 (November 23, 2026) announced an upcoming change to it: in a future release, on or after November 30, 2026, marketplaces listed there would auto-update by default. The opt-out applies per marketplace and goes on that marketplace's entry:

```json
"autoUpdate": false
```